Informatica Catalog Discovery, a plugin in the Claude marketplace, makes a claim in its listing about the effect of its MCP server on large language models (LLMs). By giving AI agents access to data assets in Cloud Data Governance and Catalog (CDGC), the listing says, the server "enables LLMs to ground their responses in governed, accurate enterprise data context."